On sales calls, an engineer demonstrates a detection-rule writer live, and prospects watch the text crawl out of Claude Mythos 5.2. Her company is verified for the model and wants to keep it. So far her workaround is a pre-recorded video that she plays when the wait gets awkward.

Fast mode addresses this. Claude Mythos 5.2 supports it, and it delivers faster output in Messages API requests at premium pricing. The model's standard comparative latency is Moderate and its base price is $8 input and $40 output per million tokens; fast mode pays a premium for speed without a change of model.

Because of the premium, she can use fast mode for demo requests, where someone is watching, and leave background jobs at regular rates. The feature is described at https://platform.claude.com/docs/en/build-with-claude/fast-mode.